**If I define a custom tool for my Managed Agents agent on Bedrock, the agent executes it for me, right?**

No, your own code executes it. In Claude Managed Agents on Amazon Bedrock (a beta API), a custom tool is run by the API client, meaning the application that calls the API, and not by the agent. You declare the tool as an entry in the `tools` array of the Create Agent request. When the agent calls it, the call reaches your client as an `agent.custom_tool_use` event, and each such event says what the client does next. Your application therefore needs to handle `agent.custom_tool_use` events and follow what each one indicates.